`rate_limit_error`, sent with status 429 by the Compliance API's Security posture endpoint, has two possible triggers. One is the rate limit shared across the Compliance API, and the other is a lower limit that belongs to this endpoint alone. The text of `error.message` identifies which limit was used up. In both cases the caller should wait for `retry-after` before sending the request again.